**Q: I heard the ThunderPhone connector makes you confirm every campaign control twice, even stopping one. Wouldn't that be a problem if I need to halt calls fast?**

Stopping isn't held up that way. In the ThunderPhone connector for Claude, pausing or stopping a calling campaign never waits for confirmation. The second confirmation step applies to a specific set of actions: deleting an agent, deleting a phone number, discarding a draft, and starting a campaign. For those, ThunderPhone's listing says nothing changes until the second step is done. The result is that a campaign takes an extra confirmation to begin, while a request to pause or stop it goes through without one.